About 4 inches is the room a grid running from −8 to 8 needs when its cells are square and no smaller than a quarter inch. Other rules apply to the same printed math figures: black on white for photocopying, blank whenever students will plot or mark on them, and most of the page's width for a number line students mark. Claude is given these requirements in `rendering/claude-artifact.md`, which belongs to the `k12-lesson-plan-creation` skill in Anthropic's anthropics/k12-teacher-skills repository.